**If I click "put in prompt" in the code-modernization plugin's progress pane, it only types the command and I still have to submit it, yes?**

Yes. The **Next** section of this Claude Code plugin's live progress pane shows one command along with the reason it comes next. The **put in prompt** button types that command into the prompt box and never runs it; a person presses Enter. In a workspace nobody has started, the next step is `/code-modernization:modernize <name>`, which asks what you want to do and gives the first step. While the brief is unsigned, the button is **sign the brief**.